**Privacy (category 2)**

Privacy is the second category in the launch review framework of Anthropic's product-legal plugin. The key question is "New data collection, new purpose, or new sharing?" Reviewers check what data is touched, whether it is new or existing, whether the current privacy policy covers the purpose, and whether any new third party sees it. The privacy regimes for the affected users' jurisdictions are to be researched before concluding that a new notice, consent or assessment is required. Pure UI, or pure infra without new logging, triggers an auto-skip. For common findings it refers to the privacy-legal plugin's PIA (privacy impact assessment) skill.